**Hosts covered by the Agent Proxy's GitHub relay**

The GitHub relay of Claude Code's self-hosted Agent Proxy operates in sessions using Anthropic-managed git, the git access claude.ai sets up for a session. The proxy decrypts requests to github.com and to GitHub's API, upload, and archive hosts, then sends each one whole to Anthropic, which makes the request as the session's GitHub identity. Requests to a GitHub Enterprise host that your organization has registered with Claude can be included, even if all of the session's repositories are on github.com.